**Q: For approvals in Claude Managed Agents with async tools: once my user clicks "approve" on a custom tool call, I can run it immediately, right?**

Not quite. Any tool-use event with `evaluated_permission` set to `ask` needs a decision from your client when it arrives, so allow or deny it then. With the Python SDK, an approval looks like this, where `call` is the tool-use event:

```python
client.beta.sessions.events.send(
    session.id,
    events=[{"type": "user.tool_confirmation", "tool_use_id": call.id, "result": "allow"}],
)
```

Use `"deny"` as the `result` to refuse. If the call you allowed is for a custom tool, meaning one your code executes, hold off on starting it until the server echoes your confirmation. The click leads to the confirmation, and the echo is your signal to run.